Converting an existing create request into a file is mostly a copy: the body you would send to the Claude API's create endpoint for that kind becomes the file's content. You may choose JSON, YAML or Markdown for it. That choice does not extend to skills, which are directories rather than single files. A skill such as `skills/pr-summary/` has a `SKILL.md` at its root with `name` and `description` frontmatter, and the directory goes up as a single bundle. These are the file rules of `ant apply` (`ant` CLI 1.30.0 or later).